A fourth-grade teacher drafts a reading worksheet for her struggling readers and puts a graphic organizer, two sentence starters and a set of margin cues on every question. She wonders whether more help is always better.

Anthropic's `k12-lesson-differentiation` skill, included with Claude for Teachers, says it is not. The skill adapts an existing lesson into below, at and above proficiency-level versions, and its English language arts (ELA) reference caps embedded scaffolds at 1–2 per task. An embedded scaffold is a support printed on the task itself, such as an organizer, a sentence support or an annotation cue.

The stated reason is cognitive load. Over-scaffolding shifts a student's effort to navigating the supports rather than engaging with the text or the writing, and the reference calls this "equally harmful as under-scaffolding." To meet the cap, her worksheet would carry no more than two such supports on any one task.